US Congress trades, ETF data, earnings and macro calendars, prices, fundamentals, stock scores and peers, and options data are all available inside Claude from a single marketplace plugin. These datasets sit beside the plugin's main subject, short interest, which describes how heavily a stock is shorted. The plugin that carries them is ORTEX, made by the company of the same name.